**`span.` and `workflow_run.` event types in Managed Agents**

`span.` and `workflow_run.` are two prefixes used by session event types in Managed Agents, in beta on the Claude API. The five `span.` types are `span.model_request_start`, `span.model_request_end`, `span.outcome_evaluation_start`, `span.outcome_evaluation_ongoing` and `span.outcome_evaluation_end`. The seven `workflow_run.` types are `workflow_run.created`, `workflow_run.status_running`, `workflow_run.status_idle`, `workflow_run.status_ended`, `workflow_run.error`, `workflow_run.phase_started` and `workflow_run.phase_ended`. Any of the twelve works as a `types[]` value on the List Events endpoint, `GET /v1/sessions/{session_id}/events`.